**How do I pull the full conversation for one remote session through the Compliance API? I have an ID starting with `cse_`.**

That `cse_...` value is the remote session identifier, and it goes in the path as `claude_remote_session_id`:

```
GET /v1/compliance/apps/sessions/remote/{claude_remote_session_id}/messages
```

The Compliance API answers with the transcript of that single remote session: the user's prompts, the assistant's responses, and the tool calls with their results. Send the `anthropic-version` header with the request; the endpoint also takes the optional `x-api-key` header. Calling it the "full" conversation overstates things a little, because thinking blocks and images are not part of the transcript.